**Sending a document to Claude as a list of blocks**

To give Claude a citable document made of separate pieces, a developer writes each piece as a content block, for example `{"type": "text", "text": "First chunk"}`, and collects the blocks in a list. In a Messages API request, that list goes in the `content` field of the `document` block's `source`, and the source's `type` is set to `content`. A document built this way is called a custom content document.

```json
"source": {
  "type": "content",
  "content": [
    {"type": "text", "text": "First chunk"},
    {"type": "text", "text": "Second chunk"}
  ]
}
```